The routing section of a preserved-thinking migration report, headed "Reasoning lost by routing", covers Claude API conversations sent to a model that cannot read their existing `thinking` blocks, a condition identified as `model_binding_mismatch`. It lists those conversations, the turns affected and a recommended routing decision. Reasoning lost because the application edited its history, on a model such as Claude Mythos 5.1, is a different kind of loss and appears under "Causes found" instead.